**Adjusting a lead agent as its session starts**

A developer wants a session whose lead agent, and the copies of itself that it lists with `{"type": "self"}`, use a different set of MCP servers than the saved definition declares. The Claude Managed Agents beta allows this at session creation. One caution applies: altering an `inference_geo` pin in the same way triggers a fresh check that lead and listed agents share a geography (or that none pins one), with a 400 validation error if they differ. The mechanism is called agent configuration overrides. Agent lists of the `multiagent_20261001` type aren't available on Amazon Bedrock.